Arjun publishes Claude Code add-ons for his design agency. Two colleagues report trouble on the same day. One install fails outright on a repository that pulls in a nested repository. Another finishes with a warning where a success message used to be.

Both outcomes follow from Claude Code 2.1.323 (November 12, 2026). It changed marketplace and plugin installs to fail when a git submodule, a repository nested inside another, isn't on the commit that its repository records. It also changed `claude plugin install` and `/plugin` to show a warning instead of success when a plugin's install command writes to stderr, the standard error stream.

For the first report, Arjun looks into why the submodule ends up on a commit other than the recorded one. For the second, he checks what his install command writes to stderr, since that output is what triggers the warning.